**I switch models a lot in Claude Code. Can each one have its own auto-compact threshold, rather than one global number?**

Yes. The `/autocompact` command saves an auto-compact window (how full context gets before automatic compaction) for the model you're currently using. Claude Code stores it under `modelSettings`, and for that model the saved value takes precedence over an `autoCompactWindow` key in the same file.

In a terminal session there's a second route: run `/config` and pick a size in the **Auto-compact window** row. That choice is also saved under `modelSettings` for the current model. The row needs Claude Code v2.1.334 or later.